What should the numbers look like when a long interview-practice session is reusing its history properly? A developer of a job-coaching product has per-turn token logs from the Claude API but no baseline to compare them with.

With prompt caching working in a steady multi-turn loop, the three `usage` fields follow a recognizable pattern:

- `cache_read_input_tokens` covers the whole prior prefix and rises from turn to turn.
- `cache_creation_input_tokens` is roughly the previous assistant output plus the newly appended input, so it stays small relative to the conversation.
- `input_tokens` is just the tail after the last breakpoint, the `cache_control` position up to which the prompt is cached.

In the coaching logs, then, each write should be about the size of the interviewer's last question plus the candidate's new answer, and reads should keep climbing.